**My cost spreadsheet has Claude prompt cache reads hardcoded at 10% of the input price. Still accurate?**

Only for some models. A tenth of the input price is the ceiling for a cache read (tokens served from the prompt cache), and the actual rate depends on the model:

| Model | Cache read, as a multiple of input price |
| --- | --- |
| Claude Haiku 5.5 | 0.1x |
| Claude Opus 5.5, Claude Sonnet 5.5 | 0.05x |
| Claude Fable 5.1, Claude Fable 5.2 | 0.025x |

A flat 10% overstates read costs by two times on Claude Opus 5.5 and Claude Sonnet 5.5, and by four times on Claude Fable 5.1 and Claude Fable 5.2. Make the read rate a per-model column. The write multipliers are the same on every current model.